**My Zoom Team Chat bot calls an LLM before it replies, and the webhooks keep timing out. I suspect I need to acknowledge the request first and do the slow work afterwards. Is that the fix?**

Yes. The Team Chat webhook guide in the Zoom plugin (anthropics/knowledge-work-plugins) says webhook timeouts are caused by a slow response, and its fix is to return a 200 status immediately and process the event asynchronously. The guide states that Zoom expects a 200 response within 3 seconds, and it warns that awaiting a slow LLM call before responding may time out.

Its recommended pattern verifies the signature, responds, and only then starts the processing:

```javascript
app.post('/webhook', (req, res) => {
  verifyZoomWebhookSignature(req);

  // Respond immediately
  res.status(200).json({ success: true });

  // Process asynchronously
  processWebhookAsync(req.body);
});
```

Your LLM call belongs in the asynchronous step, after the 200 has been sent.